Four things can go wrong when one question is searched across several workplace tools. A tool may be unavailable, a single tool may come back with no results, every tool may come back empty, or a tool may be rate limited. Those four situations make up the list headed "Fallback Strategies" in the `search-strategy` skill, which guides Claude's searches in the enterprise-search plugin from the anthropics/knowledge-work-plugins repository on GitHub.